Within a user-defined Claude API tool, `input_examples` sits at the same level as `name`, `description` and `input_schema`. Its value is an array of input objects, and each object has to be valid under the tool's `input_schema`. This Python tool definition has a required `location` and an optional `unit`:

```python
{
    "name": "get_weather",
    "description": "Get the current weather in a given location",
    "input_schema": {
        "type": "object",
        "properties": {
            "location": {"type": "string"},
            "unit": {"type": "string", "enum": ["celsius", "fahrenheit"]},
        },
        "required": ["location"],
    },
    "input_examples": [
        {"location": "San Francisco, CA", "unit": "fahrenheit"},
        {"location": "Tokyo, Japan", "unit": "celsius"},
        {"location": "New York, NY"},
    ],
}
```

The third entry leaves out `unit`, which the schema allows.